**Q: I've been keeping my MCP tool schemas to a tiny subset of JSON Schema. How much freedom does the 2026-07-28 spec give me?**

Considerably more. The 2026-07-28 Model Context Protocol (MCP) revision, through SEP-2106, loosened `inputSchema` and `outputSchema`, which describe a tool's input and output, to allow any JSON Schema 2020-12 keywords. It also loosened `structuredContent` so that it may hold any JSON value. The freedom came with constraints attached: the revision added requirements for resolving `$ref` references and resource bounds for composition keywords. If your schemas start to rely on `$ref` or on composition, those two additions apply to them.